**Decision guide: top-level `system` field or a system message in `messages`?**

A Claude Messages API request on a model that supports mid-conversation system messages, such as `claude-opus-5-6`, offers two homes for an operator instruction: the top-level `system` field and a message with `"role": "system"` inside `messages`. You can use both together. These questions settle which one fits.

**Should the instruction cover the entire conversation?** Write it in the top-level `system` field.

**Did the need appear partway through?** Append a system message. It applies from its position onward.

**Is there a cached history to protect?** Prompt caching reuses an unchanged request prefix. Appending a system message alters none of the cached turns, so the request that introduces the new rule still gets them from cache. This benefit exists only when caching is on. Without a `cache_control` field, either the automatic top-level form `cache_control={"type": "ephemeral"}` or an explicit breakpoint, the API caches nothing and each request is charged the regular input price for all of its tokens.

**Does the new instruction contradict an old one?** There is no need to edit the old text. For subsequent turns, a mid-conversation system message outranks the top-level field, and among system messages the later one prevails.

**Is the change about effort rather than instructions?** A system message can hold `output_config.effort` to switch the effort level in the middle of a conversation. Per-message effort is a beta capability.

**Did you enable caching and still see zeros?** Values of 0 for `cache_read_input_tokens` and `cache_creation_input_tokens` are expected while the conversation is below the minimum cacheable prompt length, and they stay there until it grows long enough.